**Decision guide: does Pyvar Credit Risk cover your calculation?**

An analyst who wants Claude to run a credit-risk calculation can check the task against what the Pyvar Credit Risk plugin advertises in its listing in the Claude plugin marketplace on claude.com. The plugin includes the skill `pyvar-credit-risk`, which uses the live pyvar.com API to run pyvar's credit-risk functions, 55 in all.

*Loss estimation.* Expected loss is among the skill's named functions, along with PD/LGD/EAD, meaning probability of default, loss given default and exposure at default.

*Credit value at risk (VaR).* Two methods are named for the skill, Vasicek and Monte Carlo.

*Capital.* Both IRB (internal ratings-based) and standardised capital are on the skill's list. The plugin's summary abbreviates the pair as IRB/SA.

*Counterparty exposure and valuation adjustments.* SA-CCR, the standardised approach for counterparty credit risk, is covered. For XVA, the collective term for valuation adjustments, the plugin claims the "full suite", and the skill's description spells out CVA, DVA and FVA, the credit, debit and funding adjustments.

*Credit default swaps.* The skill lists CDS pricing.

*Accounting and scoring.* IFRS 9 ECL, which is expected credit loss under the IFRS 9 standard, appears in the plugin's summary of its 55 functions, and so does scoring.

A task that falls under one of these headings matches something the Pyvar Credit Risk listing names explicitly. For any other task, the listing does not settle the question, because it gives function areas without enumerating all 55 functions, and the displayed description of `pyvar-credit-risk` trails off after CDS pricing.